**We've failed over and are running on our last replica, but no requests are failing. Would Claude treat that as urgent in an investigation?**

It would count it as raising urgency. The `incident-investigate` checklists in the claude-tag-oncall plugin ask, "Is there a workaround, and is margin left?" Running on the last replica, zone or provider raises urgency even while nothing is failing yet.

The same question also works in the other direction. Urgency is lower when users can retry or take another path, or when a temporary mitigation is holding. This is one of four generic questions that Claude uses to reason towards a severity guess, and the team's own severity levels in the oncall memory take precedence over it.